# Listing Message Batches in the Claude API

A Message Batch is an object of the Message Batches API that has its own ID and reports the progress of the requests it holds. The List Message Batches endpoint, which belongs to the beta reference of the Claude API, retrieves these objects with a `GET` request to `/v1/messages/batches`. Its scope is a Workspace: the call lists all Message Batches within that Workspace, and the batches created most recently come first.

The simplest call sends an API key as a bearer token, along with a version header:

```bash
curl https://api.anthropic.com/v1/messages/batches \
    -H 'anthropic-version: 2026-10-21' \
    -H "Authorization: Bearer $ANTHROPIC_API_KEY"
```

Results arrive in pages. This request sets no page size, so the default of `20` items per page applies. The optional `limit` query parameter changes the number of items per page, and it accepts values from `1` to `1000`. Because the order is newest first, a request with `limit=1` returns the batch that was created last.

Four fields make up the response body:

| Field | Type | Content |
|---|---|---|
| `data` | array of `BetaMessageBatch` | The batches on this page |
| `first_id` | string or null | The first ID in `data` |
| `last_id` | string or null | The last ID in `data` |
| `has_more` | boolean | Whether more results exist in the requested page direction |

Code that parses the response should allow for `null` in both `first_id` and `last_id`, since each is typed as a string or null.